**Since a model has to read the message to route it, I figure Auto adds a fee per chat. How much is it?**

There is no fee for the routing. With Auto, the model router in unified Claude (beta for Enterprise plan organizations), each chat is billed at the normal price of whichever model was picked: Haiku 5.5, Sonnet 5.5, or Opus 5.5.

Your total can still move, depending on your mix of work. When Auto selects a larger model than you would normally use, cost rises. When it selects a smaller one than usual, cost falls. For example, a chat that Auto sends to Haiku 5.5 is charged at the Haiku 5.5 price.